**A common misconception about setup tokens on Claude Enterprise MCP tunnels**

*The belief:* "Each cluster that runs our MCP tunnel can simply be set up with its own setup token. The clusters are independent, so their certificates don't affect each other."

*What actually happens:* The installs of the tunnel stack run on separate clusters, but they belong to one tunnel, and certificate authorities (CAs) are counted per tunnel. Setting up an install with a setup token adds a CA to that tunnel, and the added CA counts against a maximum of two.

Follow the count for a tunnel on two clusters:

- The first cluster uses a setup token. The tunnel has one CA.
- The second cluster also uses a setup token. The tunnel has two CAs and is at its limit.
- A CA replacement is wanted later, and there is no room left for it.

*The better plan:* Have the clusters share your own CA. On Helm, your own CA is held in a Secret such as `tunnel-ca`, whose name changes if you replace that CA, while a CA stored by setup sits in the `mcp-tunnel` Secret along with the server certificate.

*Docker Compose hosts work differently:* An added host doesn't run setup or schedule renewal. It uses the server certificate and CA of the first host, the one that you set up first.